**`readOnlyHint` on custom tools**

`readOnlyHint` is an annotation field that enables parallel execution for a custom tool in the Claude Agent SDK. Custom tools, the ones you define with custom tool handlers, default to sequential execution. Setting `readOnlyHint` in the tool's annotations changes that. The field name comes from the MCP SDK, and the TypeScript and Python Agent SDKs both use it with the same spelling.